After his team locked down outbound traffic, a backend developer finds that Claude's sessions still clone repositories fine, but `gh` commands no longer reach GitHub. The sessions run in a Claude Code self-hosted environment, the public beta on Team and Enterprise plans where cloud sessions execute on runners inside your network. The runners use `--use-anthropic-git-proxy`, which sends `github.com` git traffic through `api.anthropic.com`, so the operator assumed that no GitHub host was needed.

The host to check is `api.github.com` on port 443. It is required when the runner image includes the GitHub CLI and sessions are given a github.com credential, such as a `GH_TOKEN`. That requirement holds with or without `--use-anthropic-git-proxy`. The operator should allow the host and keep the token tightly scoped, since Claude can use any GitHub credential a session can read, with whatever access it grants.